`rate_limit_id` and `workspace_id` are the two ID strings at the top level of each entry returned by the Claude API's beta List Workspace Rate Limits endpoint (`GET /v1/organizations/workspaces/{workspace_id}/rate_limits`). `rate_limit_id` is the `id` of the organization's RateLimit entry that this workspace entry applies to. `workspace_id` is the ID of the workspace that the entry applies to.